**Briefing for owners and admins: settings, beta products, and subscriptions**

Several capabilities in Chapter 16 of Anthropic's guide "The AI investment firm" come with a condition attached. This briefing collects four of them.

**Cloud sessions need an owner's action.** Scheduled tasks can run overnight with nobody at a desk when cloud sessions are on. On Claude Enterprise plans, it is an owner who turns them on, for the teams that need them.

**Claude Design and Claude Slides are in beta.** Enterprise admins decide when to turn these two products on. Claude Design takes a person's description and produces a first draft of a one-pager or prototype on the firm's design system. Claude Slides handles presentations, drafting a deck from notes, reports, or earlier work in a conversation. Both allow export of drafts to PowerPoint or PDF.

**Claude Managed Agents is also in beta.** It is the option in which Anthropic hosts agents that the firm's developers have built with the Claude Agent SDK (software development kit). The alternative is for the firm to run those agents in its own environment.

**Data providers may need separate subscriptions.** Anthropic's financial services plugins supply finance skills and connectors for data providers. FactSet, S&P Global, LSEG, Morningstar, PitchBook, and Moody's are the examples that the guide names. Each of these providers may require a subscription of its own.